**What a Zoom Linux meeting bot's `main()` does after authentication starts**

Once a headless bot has initialized the Zoom Meeting SDK for Linux and begun authenticating, its `main()` needs something to run. In the Zoom plugin's example, the order is the example's own `InitMeetingSDK()` helper, then its `AuthMeetingSDK()` helper, then a loop. A timeout added with the value 1000 points to `timeout_callback`, whose `TRUE` return value means keep running. The loop comes from GLib, included as `<glib.h>` and started with `g_main_loop_run(loop)`.

```cpp
#include <glib.h>

GMainLoop* loop;

gboolean timeout_callback(gpointer data) {
    return TRUE;
}

int main(int argc, char* argv[]) {
    InitMeetingSDK();
    AuthMeetingSDK();
    loop = g_main_loop_new(NULL, FALSE);
    g_timeout_add(1000, timeout_callback, loop);
    g_main_loop_run(loop);
    return 0;
}
```